`/claude-api` is a Claude Code command that can migrate a project's code to a newer Claude model. You type the command followed by a plain-language instruction describing the migration. A developer whose project calls Claude Platform on AWS with an older Claude Opus version could enter this in Claude Code:

```text
/claude-api migrate this project to the latest Claude Opus model
```